Yusuf, founder of a small software company, has a style guide that calls for formal language, while his salespeople talk casually on calls. He expects any brand tool to stall on that mismatch.

Tribe AI's Brand Voice plugin for Claude Cowork treats such cases as open questions, meaning ambiguities it cannot resolve and raises for team discussion. They arise from conflicting documents, missing guidelines, or a divergence between the stated brand and the practiced one. A key design decision in the plugin is that open questions are "a feature, not a failure," and every ambiguity it surfaces includes a recommendation.

Because each question carries an agent recommendation, Tribe AI describes the result as a "confirm or override" interaction rather than a dead end. Yusuf's team reads the recommendation and either accepts it or decides differently.